**How to audit a deployment's run history in Python**

Claude Managed Agents (beta, `managed-agents-2026-04-01`) keeps a record of each attempt to trigger a deployment, the object that starts agent sessions on a cron schedule. The record is called a deployment run, and its ID begins with `drun_`. One is written whether or not a session was created, which lets you inspect failures that never produced a session. The Python SDK adds the beta header to `client.beta.deployment_runs.*` calls automatically.

**1. List everything.** A successful run holds the `session_id` it created. A failed run has no session and holds an `error` instead, so one expression covers both cases:

```python
for run in client.beta.deployment_runs.list(deployment_id=deployment.id):
    print(run.created_at, run.session_id or run.error.type)
```

**2. Narrow to failures.** Pass `has_error=True`. The error's `type`, such as `environment_archived_error`, classifies why session creation was rejected, and `message` gives the detail.

```python
for run in client.beta.deployment_runs.list(deployment_id=deployment.id, has_error=True):
    print(run.created_at, run.error.type, run.error.message)
```

Without an SDK, the same query is `GET /v1/deployment_runs?deployment_id=...&has_error=true`.

**3. Fetch one run.** When you already hold a run ID, retrieve it directly. A `deployment_run.*` webhook event is one place to get that ID: it arrives as `data.deployment_run_id`.

```python
run = client.beta.deployment_runs.retrieve(run_id)
```

The HTTP form is `GET /v1/deployment_runs/{deployment_run_id}`.

**4. Follow the successes.** A run record tells you about the trigger attempt. To see what the agent then did, take `run.session_id` and follow that session through the event stream or webhooks, as you would any other session.